**Q: After an update, users on our third-party Claude Desktop deployment got a consent prompt about our credential helper. Why, and can I approve it for everyone?**

That prompt arrived in Claude Desktop v1.25927.0 (2026-08-04). On third-party (3P) deployments, each user is asked once for consent when the bootstrap configuration includes settings that run local commands, such as credential helpers and local connectors. The same release added `trustBootstrapLocalExec`, which accepts those settings for everyone in advance when set to `true`. It defaults to `false` and is accepted only from MDM (device management) or a local configuration file. Version v1.26832.0 (2026-08-06) renamed the key to `trustBootstrapDelivery`, and the previous name continued to work in existing profiles.